Darnell designs printable planners for Etsy. Reading his feedback, he notices buyers keep raising the same questions and misunderstanding the same details, and he suspects his product pages are unclear.

Review Replies for Etsy, a plugin in the Claude marketplace, includes a skill for this named use-reviews-in-listing. According to its description, it uses what buyers say in Etsy reviews to improve a listing in three ways: answering common questions, fixing unclear facts, and using buyers' own words. It is meant for when a seller wants to turn reviews into better descriptions or FAQs, meaning short lists of frequently asked questions with answers. Darnell can ask Claude to use his reviews to rewrite a planner's description or build an FAQ, and use-reviews-in-listing draws on his buyers' comments to address the recurring questions and unclear details.